Users of a research agent stare at a blank panel between tool calls, so its developer tries to show notes on what Claude is doing. She sets `display` to `"updates"` in the `thinking` field, and the Claude API returns a 400 `invalid_request_error`:

```text
thinking.{type}.display: Input should be 'summarized', 'omitted'
```

The `display` setting chooses what the response shows of Claude's thinking. This message appears when the value is unknown, or when it is `"updates"` and the request lacks the matching beta.

She can send one of the two values that the message lists, or add the beta. Progress updates, requested with `"updates"`, need `thinking-display-updates-2026-08-18`. Thinking titles, requested with `"titles"`, need a separate beta, `thinking-display-titles-2026-12-01`, and only streaming requests receive titles. Since her goal is notes between tool calls, she adds the first beta.